**Fast mode in Claude Tag**

Fast mode gives a Claude Tag thread in Slack faster output in exchange for a higher cost per token. It is the same fast mode that Claude Code has. The trade makes sense where response time outweighs cost, and a thread working a live alert is a typical case. An Owner must allow it for the organization first, and Claude Tag itself is available on Team and Enterprise plans.